A project link is required for each Google Cloud project that sends user profile IDs to Claude Models on Google Cloud (Google managed). It connects the project to the organization that creates your user profiles. After linking, tell your Anthropic account team which projects you linked. Companies that offer zero data retention (ZDR) have an earlier step: review how to keep ZDR off a Google Cloud project before linking one for end customers who aren't eligible.